Anthropic's `k12-lesson-plan-creation` skill requires Claude's closing message to offer 3–4 high-leverage, specific iteration options, customized to the lesson's subject and topic. The skill forbids the phrase "let me know if you want changes" and calls it a non-offer. Its example, written for a 3–5 ELA reading comprehension lesson, proposes adding more scaffolds for English learners, differentiating by proficiency level, or adapting the lesson to the teacher's state standards.